**Q: I'm building a small internal tool that pushes agent config changes, and it has to support the Claude API, AWS and Google Cloud. Do I need three payload formats?**

One payload format is enough. The JSON body of an Update Agent request (Claude Managed Agents, beta) is the same on the direct Claude API, Claude Platform on AWS and Google Cloud (Anthropic managed), for instance:

```json
{"description": "updated", "system": "...", "version": 1}
```

Your tool has to branch only on the URL, the authentication (Anthropic API key, AWS SigV4 signing or Google access token) and how the workspace is named (a header on AWS, a path segment on Google Cloud). Note that `version` guards against concurrent overwrites: the request fails if it doesn't match the agent's current version, and omitting it applies the update unconditionally.